The troubleshooting advice in the bio-research plugin's nf-core/atacseq 2.1.2 reference (anthropics/knowledge-work-plugins) covers three problems. For low FRiP (fraction of reads in peaks), it says to check library complexity in `plotFingerprint/`, and notes that the low value may indicate over-transposition. For few peaks, it suggests lowering the threshold with `--macs_qvalue 0.1` or using `--narrow_peak false` for broader peaks. High duplicate rates, it says, are normal for low-input samples, and the pipeline removes duplicates by default.